Of the two thinking-off values on the Claude Messages API, `"disabled"` is the one that covers the whole turn. On a model that accepts it, Claude does not think at any point, and the response is limited to text and tool calls. Claude Haiku 5.5 (`claude-haiku-5-5`) is one such model, as long as effort is `high` or lower. The Python SDK argument is:

```python
thinking={"type": "disabled"}
```